When you want nothing from the Activity Feed except views of your data by someone at Anthropic, Claude Platform on AWS lets you ask for Access Transparency events alone. Build a `GET` request over HTTPS from these parts and sign it with AWS credentials:

```text
Host:   aws-external-anthropic.{region}.api.aws
Path:   /v1/compliance/activities
Header: anthropic-version: 2023-06-01
Query:  activity_types%5B%5D=anthropic_access
```

Replace `{region}` with a region where one of your workspaces lives. The query string is not required. Unencoded brackets in it cause a signature mismatch, so send the filter exactly as `activity_types%5B%5D=anthropic_access`.